Halfway through debugging an appliance-manual Q&A tool, a developer realizes that the Claude Console is showing the staging project while the bug report concerns production. She looks around the settings page she has open for a switch and is about to sign out and back in.

Claude Platform separates such environments into workspaces, and the Console has a workspace picker for moving between them. The picker sits in the sidebar of pages that belong to a workspace. Files, at `platform.claude.com/files`, is one such page: she opens it and chooses the production workspace in the sidebar picker.

If she holds the organization user or organization developer role and production is a workspace that an admin created, she must have been explicitly added to it. Organization admins receive Workspace Admin access to all workspaces automatically.